A contractor helping a bakery chain learns that Claude was switched on by a setting stored in one Slack channel itself. He wants the identifier for that channel as the record gives it, and he expects something beginning with `C`.

The value begins differently. In the Anthropic Terraform provider's `anthropic_beta_claude_tag_slack_channel` data source for Claude Tag, `sources` names the settings level behind each value. The `slack_channel` level, under both `sources.enabled` and `sources.environment_id`, carries a read-only string called `slack_channel_id`. It is the channel's identifier starting with `slch_`, the same prefix as the data source's `id`. The matching name in `find_one_by` means something else: `find_one_by.slack_channel_id` takes Slack's own identifier, the kind found in `slack.channel_id`, which starts with `C` or `G`.

The two paths are:

```
sources.enabled.slack_channel.slack_channel_id
sources.environment_id.slack_channel.slack_channel_id
```